**Does each request in a batch carry its own beta setting?**

*I figured I'd name the beta on every individual request in my Claude Message Batch. Is that where it goes in Go?*

It goes one level higher. In the Claude Go SDK you switch on beta features for a Message Batch with the `Betas` field of `BetaMessageBatchNewParams`, the struct that describes the batch as a whole. The field's type is `[]anthropic.AnthropicBeta`, a slice of beta names:

```go
params := anthropic.BetaMessageBatchNewParams{
    Betas: []anthropic.AnthropicBeta{"output-300k-2026-03-24"},
    // Requests go here.
}
```

The beta in this example lifts the `max_tokens` cap to 300,000 for batches on supported models, which exclude Claude Opus 5.6 and Claude Sonnet 5.6. Since `Betas` belongs to the beta params struct, submit the batch through `client.Beta.Messages.Batches`.